The RelayOrb plugin for Claude, listed in the Claude marketplace, comes with two included items. One is a connector called Relayorb, written with a capital R, which connects to `mcp.relayorb.com`. The other is a component called `relayorb`, written in lowercase. Both appear under the "What's included" heading of the plugin's listing.